`mcp_toolset` entries accept the prompt caching marker directly. In a Claude API request, add `"cache_control": {"type": "ephemeral"}` to the `mcp_toolset` entry itself, and the API moves the breakpoint to the final tool that the entry expands into. This placement exists because the order of tools inside an MCP toolset isn't under the developer's control, so the developer can't pick out the last tool and mark it by hand.